Two engineers at a logistics startup each start a job to reorganize the same agent memory in place, minutes apart. Mateo, the second one, gets an error and wants to know why.

In the Claude API's beta Dreams feature, these jobs are dreams: asynchronous jobs that use past sessions to produce a reorganized version of a memory store. Mateo's create request set `output_behavior`, the setting for which memory store receives the result, to `update_existing`. Another dream writing into that same memory store hadn't fully stopped.

In that case the API returns `BetaTargetStoreHeldErrorObject` with status 409 and `type: "conflict_error"`, and it sets the `x-should-retry` header to `false`. The other dream is `pending` or `running`, or it has just stopped and is still finishing its last writes, so even a freshly stopped dream can cause this error.